**Confidence calibration in the SRE agent breakout**

Confidence calibration is one of the system prompt experiments in the SRE agent breakout of Anthropic's `agent-sdk-workshop`. It consists of adding this line to the prompt:

```text
State confidence as high/medium/low and say what evidence would change your mind.
```

The instruction asks the agent for a confidence level on a three-step scale and for the evidence that would alter its view.